**Briefing: Why Anthropic Built Code Review**

*Subject.* Code Review, a Claude Code feature announced by Anthropic on March 9, 2026. It dispatches a team of agents on every pull request (PR) to catch bugs that a quick skim misses, favoring depth over speed.

*The problem Anthropic described.* In the announcement, Anthropic said code output per Anthropic engineer had grown 200% in the last year, and that code review had become a bottleneck. The company said it heard the same thing from customers every week: developers were stretched thin, and many PRs received skims rather than deep reads. Anthropic stated its goal as having a reviewer it could trust on every PR, and presented Code Review as the result.

*Internal use.* Anthropic runs Code Review on nearly every one of its own PRs. It reported in March 2026 how often PRs received substantive review comments before and after adoption:

| Period | PRs with substantive review comments |
|---|---|
| Before Code Review | 16% |
| With Code Review | 54% |

These figures are Anthropic's own and describe its internal pull requests.

*Scope of the tool.* The agents find, verify and rank bugs before code reaches production, but they do not grant approval. That decision stays with human reviewers. Anthropic's position is that Code Review closes the gap so those reviewers can cover what is shipping.